**Ask your org**

**Ask your org** is a project that Claude Desktop on third-party platforms (3P) offers to administrators in its in-app configuration window, in the **Add** menu of **Managed projects**. In this project, Claude answers questions about the organization, drawing on the connectors that the user has on. Managed projects are the ready-made projects that an administrator adds to every user's projects, a feature of Claude Desktop 20.10192.0 or later.